**Turning off scheduled tasks in Cowork and Code**

An administrator of a third-party (3P) Claude Desktop deployment who wants no scheduled tasks in Cowork or Code has had a switch for that since v2.110.0 (2026-09-15). Using it affects more than future scheduling: tasks that already exist cease to run, the Scheduled page disappears from view, and Claude loses the ability to schedule further work. The way to do it is to give `scheduledTasksEnabled` the value `false`.